**Q: Before I spend tokens on a first run, how can I tell whether my Claude Managed Agents setup has everything the job needs?**

Walk through the job description clause by clause and check five things:

1. Every action maps to an enabled tool or MCP server. "Look it up online" needs `web_search` / `web_fetch` set to `enabled: true`, and "open a PR" needs the GitHub MCP server, not only a repo mount.
2. Every MCP server and repository mount has its credential.
3. Every external host is reachable under the environment's networking choice.
4. Every file, repo or dataset the job references is mounted.
5. "Done" is checkable.

A config that fails any of these is under-resourced for the job. Resolve the gap first, then start the session.